Picture a trip-planning assistant on the Claude API that uses tools over several rounds while its user watches text appear. Its TypeScript code needs incremental output for display and a whole message for the tool-use loop to work with. The Anthropic TypeScript SDK provides the first through `stream()` and the second through `finalMessage()`. Pairing those two calls with a tool-use loop is the SDK's pattern for streaming agentic loops, and its name is the Streaming Manual Loop.

```typescript
stream.on("text", (text) => process.stdout.write(text)); // stream comes from client.messages.stream()
const turn = await stream.finalMessage();
```